**No need to hunt for a GitHub or Microsoft 365 server**

Nadia leads a small platform team that is adopting Claude Desktop on 3P. Her engineers want Claude to work with GitHub, the operations staff want Microsoft 365, and everyone wants web search. She has started looking for outside servers that she could host for each one.

She can stop that search, because the Microsoft 365, web search, and GitHub servers ship inside the Claude Desktop on 3P app. They are called built-in connectors. For other systems, such as her team's internal deployment dashboard, she adds a managed MCP server: a remote (HTTP or SSE) or local (stdio) connector that she deploys to users' devices. One practical detail applies to the built-in servers: in Claude Desktop 20.24353.0 or later, a change to one still makes the app ask the user to restart.